A missing calendar connection does not end the weekly prep briefing, because Claude is told to gather the meetings from the user instead. The condition and the requested details are written as follows:

```
2. If no ~~calendar connector is available, ask the user to list their external calls (company name, date, attendees).
```

This is the second step of the weekly-brief command, which ships in the partner-built Common Room plugin within Anthropic's GitHub repository knowledge-work-plugins.